**I've never used a skill in Claude. Is there something ready-made I can try before building my own?**

Yes. Open Customize > Skills and add a pre-built skill from Discover. A skill is a packaged way of doing a particular kind of task, and after you add one, Claude loads it automatically when you describe a task that references its name or description.

Skills are available on Free, Pro, Max, Ultra, Team and Enterprise plans and need Code execution and file creation turned on. On Free, Pro, Max and Ultra, check that setting in Settings > Capabilities. On Team and Enterprise, an organization Owner controls both the setting and Skills.